**`client.beta` plus `betas`: the SDK pairing for Claude betas**

`client.beta` and `betas` work together in the Claude client SDKs. The first is the namespace for calling the Claude API with beta (experimental) features enabled, the second receives the beta names, and the SDK turns those names into the `anthropic-beta` header. Several languages spell them differently:

| Language | Namespace | Beta names |
| --- | --- | --- |
| C#, Go | `client.Beta` | `Betas` |
| Java | `client.beta()` | `.addBeta()` |
| Rust | `client.beta()` | `.add_beta()` |
| PHP | `$client->beta` | `betas` |